**Can NDA triage run each morning without me kicking it off?**

Yes, with a scheduled task in Claude Cowork. Ask Claude to set one up, or open **Scheduled** in the sidebar. This example uses your customized `/review` skill from the Commercial Legal plugin:

```
Set up a scheduled task for weekdays at 9am: run /review on every file in NDAs/Intake that wasn't there on the last run. Route cleared NDAs to DocuSign for signature and move them to NDAs/Processed. For anything with exceptions, write the triage card to NDAs/Exceptions and post the list to #legal-nda-review in Slack so counsel picks it up.
```

Only files added since the last run are reviewed. Cleared NDAs move to `NDAs/Processed`, but the executed copy lands wherever your DocuSign envelope settings already send it.